"Explain recursion" and "write a limerick" rest on stable knowledge, so `claude-sonnet-5-6` answers them directly. The same goes for established facts, math, science fundamentals, brainstorming, greetings and analysis of text already supplied in the conversation. "What was announced at yesterday's conference?" is different. News, current prices, rates, scores, statistics, facts about organizations, people or products that may have shifted, and explicit requests to search all lead the model to use the web search tool, when the Claude API request includes it.